Artifacts in Claude are pieces of work that a user creates and shares directly from a chat. They include documents, slide decks, designs, animations, and dashboards that update on their own. The user tells Claude what is needed, Claude builds the artifact, and the user can then share it with teammates. Which artifacts a person can make and share depends on their Claude plan.